A library-software vendor built an agent that catalogues donated books through a desktop form. To keep the history small, the developer deletes the oldest screen capture after every step. Since then, prompt caching has stopped helping.

Her rolling deletion is the cause. In a loop using Claude's computer use tool, removing one screenshot each turn invalidates the prompt cache each turn. Pruning, the removal of older screenshots, should happen in groups.

A reasonable default is to prune every 25 turns and keep the last three screenshots. If her screenshots exceed the stricter width and height limit that applies to requests with more than 20 images, she must prune often enough to stay at 20 or fewer.

Pruning is the recommended approach for models without preserved thinking. On models with preserved thinking, on-demand compaction (in beta) is preferred.